Tomasz manages a hospital network's fleet of Macs with Jamf. His console asks for a settings file and a preference domain, and he wants to know what to supply so the developers' Claude Code follows company policy.

The anthropics/claude-code repository provides the template `macos/com.anthropic.claudecode.plist` in its `examples/mdm` directory. It is used as a **Custom Settings** payload in Jamf or in Iru (Kandji). The preference domain to enter is:

```
com.anthropic.claudecode
```

The plist encodes the minimal example setting `permissions.disableBypassPermissionsMode`, which Tomasz adjusts before uploading. These templates are community-maintained and may be unsupported or incorrect, so he tries it on one Mac first and runs `/status` in Claude Code. Seeing `Enterprise managed settings (plist)` under **Setting sources** confirms that the payload was picked up.